Amara, a junior engineer at a publishing company, launches the browser test page for her team's Python MCP (Model Context Protocol) server. A teammate told her to "check the tools tab", yet she sees no tabs anywhere, only a card with the server on it.

The missing tabs are expected. In version 2 of the MCP Inspector, which the Python MCP SDK includes for debugging servers, the Tools, Prompts, and Resources tabs appear only after the inspector is connected to the server. Amara turns on the switch on the server's card, and its status moves from "Disconnected" to "Connected". All three tabs then become visible, and she can open Tools to see what the server offers. These steps describe version 2; version 1 has a different appearance.